To learn which page a browser call targets, TypeScript approval code reads `ctx.tabURL`, which can be `undefined`. The action's name is in `ctx.member` and its input in `ctx.input`. All three sit on one object passed to `confirm` in Anthropic's beta browser toolset, and its type is imported like this:

```typescript
import type { BetaConfirmContext } from "@anthropic-ai/sdk/helpers/beta/toolsets";
```

The Python SDK offers `BetaConfirmContext` from `anthropic.tools.browser`. There the URL is `tab_url`, and `input` is converted with `.to_dict()`.